A maritime history society has transcribed 650,000 words of ship logbooks and wants Claude Opus 5 to read them all at once. A volunteer developer remembers that a million tokens holds about 750k words and declares that there is room to spare.

That ratio belongs to models from before the current tokenizer, the component that splits text into tokens. The current one was introduced with Claude Opus 4.7, and on it 1M tokens is roughly 555k words or 2.5M Unicode characters. Those are the numbers to use for the 1M-token context window of Claude Opus 5.

By that estimate the logbooks overshoot by about 95,000 words. The developer should split the collection, perhaps by voyage, keeping each request below roughly 555k words. Checking the character count against 2.5M gives a second estimate. Both figures are approximate, so some margin is sensible.